**Q: Our Claude telemetry destination has both a base URL and a separate traces URL. Changing the port on the base one. Anything else to touch?**

Yes, the traces URL has to be in the same request. With the Claude API's beta endpoint `POST /v1/organizations/telemetry_destinations/{destination_id}`, when a destination has a `traces.endpoint_url`, an update that changes the hostname or port of `endpoint_url` must also set `traces.endpoint_url`. You have two choices: a URL with the new hostname and port, or `null`.

```json
{
  "endpoint_url": "https://otel.example.com:8443",
  "traces": {"endpoint_url": null},
  "headers": {"x-collector-token": "token"}
}
```

The example includes `headers` because a hostname or port change also removes every header registered on the destination, so the ones your endpoint needs must be sent again.